**Four ways to drive the tool runner in the Anthropic Ruby SDK**

The beta tool runner, created with `client.beta.messages.tool_runner`, executes the tools Claude calls and continues the conversation automatically. Three of its methods let a program read the output as the run proceeds, and a fourth adds input. In the code below, `runner` is the object that `tool_runner` returns.

`#each_message` hands over each message after Claude responds, which makes it a good place to filter content or trigger an action:

```ruby
runner.each_message do |message|
  text_blocks = message.content.grep(Anthropic::Models::Beta::BetaTextBlock)
  puts "Claude says: #{text_blocks.first&.text}" unless text_blocks.empty?
end
```

When text and tool calls should be visible as they happen, `#each_streaming` is the method to use. Its block receives a stream, whose events can be printed in real time:

```ruby
runner.each_streaming do |stream|
  stream.each { |event| print(event.text) if event.respond_to?(:text) }
  puts "\nFinal: #{stream.accumulated_text}"
end
```

For manual control there is `#next_message`, which returns a single message per call. The caller writes the loop and leaves it when the result is `nil`:

```ruby
loop do
  message = runner.next_message
  break if message.nil?
  # Process message and decide whether to continue
end
```

The fourth method, `#feed_messages`, works in the other direction. It injects messages of your own in the middle of the conversation in order to guide it. Called from an `#each_message` block, it can react to what was just said:

```ruby
runner.each_message do |message|
  if message.content.grep(Anthropic::Models::Beta::BetaTextBlock).any? { |block| block.text.include?("let me") }
    runner.feed_messages({role: :user, content: "Say 'allow me' instead"})
  end
end
```